**I wrote cascade cleanup for Claude Managed Agents vaults that removes each child row as its delete webhook arrives. Can I copy that logic for memory stores?**

It won't work there, because the two containers notify differently. Deleting a vault fires `vault.deleted` plus one `vault_credential.deleted` for every underlying credential, which is why your row-by-row cleanup succeeds. Deleting a memory store cascades to its memories and versions without any per-memory events. The single `memory_store.deleted` is the whole signal, so drop all of that store's child rows when it arrives.

One part of your code does carry over: after either deletion there is no object left to fetch, so the handler acts on the event alone and treats it as final.